`linked_billing_required` is an error that can appear with Linked billing apps (Claude Platform OAuth, beta) when Anthropic has limited your organization to billing customers. Under that limit, a link from the app to the organization that owns it works only in the **Testing** status. After you publish the app, requests billed through that link get this error.